On maintainability, the plugin-structure skill's `component-patterns.md` reference (plugin-dev plugin, GitHub repository anthropics/claude-plugins-official) offers three recommendations for Claude Code plugin authors. Patterns should be consistent, with the same structure used throughout the plugin. Nesting should be minimized so that directory depth stays manageable. Authors should also use conventions, which the reference explains as following community standards.